Now and then a price audit for an online furniture shop never begins. The progress bar waits at zero, because the code listens only for stage updates and a final result.

Workflow runs in Claude Managed Agents emit seven events, and the missing one is `workflow_run.error`. The server uses it to report an error of a run, and also a start that it refused. A refused start is exactly the case that leaves a progress bar waiting, so the handler must treat this event as news for the user.

The other six describe normal progress. `workflow_run.created` announces the run. `workflow_run.status_running` and `workflow_run.status_idle` say whether it is running or idle. `workflow_run.phase_started` and `workflow_run.phase_ended` mark its individual phases, which map well to the bar's steps. `workflow_run.status_ended` closes the run and comes with `result`, the field to read when the audit is over.